**Pairing code and apply-settings prompt in Claude Desktop (Claude for Government)**

A pairing code in Claude Desktop, a sign-in that finishes in the browser, and a small window asking to apply settings all belong to one flow. Before pressing Allow in that window, the user verifies that the listed address sits on the agency's Claude for Government host. An account confirmation may appear earlier, where the user checks the email and presses Continue. The flow begins after the app restarts with the bootstrap address that points it at Claude for Government, when the user picks Sign in with your organization.